Some workloads contain a few hard decisions among many easier steps. On Claude Platform, one model can perform such a task and escalate to a second model when it reaches a hard decision. The model doing the task is called the executor, and the model receiving the escalation is called the advisor, which gives the design its name: the executor-advisor pattern. It belongs to the multimodel strategies, which combine a frontier model with a lower-cost one to keep most tokens at the cheaper rate.